**Questions from a new team member about Claude Console reports**

**I was just added to our Claude Console. Will I be able to see the reports?**
You will if your role is Developer, Billing, or Admin. Usage and Cost reporting is visible to those roles.

**What do I select on the Usage page?**
The Usage page (platform.claude.com/usage) takes four selections: a Workspace or "All Workspaces", a model or "All Models", a month or a specific month and day, and one API key or all keys. The chart and statistics then update.

**And on the Cost page?**
Viewing costs at platform.claude.com/cost takes three selections: a Workspace or "All Workspaces", a model or "All Models", and a month. The chart, the token cost, and the tool use costs change with them.

**I want to look at one day of traffic on one API key. Where do I go?**
Use the Usage page, where you can narrow the period to a specific month and day and select the key.

**Our application generates long responses. How do I see how close output comes to our limit?**
Find the chart named "Rate Limit Use - Output Tokens" in the rate limit use section of the Usage page. It displays the hourly maximum number of output tokens per minute (OTPM) together with your current OTPM rate limit. The data is per model, so select the model that your application uses in the dropdown at the section's upper left corner.